No second bucket is needed for inventory reports in the Amazon S3 setup for Enterprise Frontier Safeguards (EFS): they land in the customer-held bucket itself. Each is a `Daily` listing in `Parquet` that covers every object version (`included_object_versions = "All"`) and adds `Size`, `LastModifiedDate`, `ETag`, `StorageClass`, `IsMultipartUploaded` and `EncryptionStatus`. Reports found under `safeguards-data/inventory` come from `anthropic-safeguards-slab` and `anthropic-safeguards-media`. Those under `inventory` come from the other two S3 Inventory configurations, `anthropic-slab` and `anthropic-media`.